Someone who wants no new location readings from a Claude-made Home Screen widget can turn off location for Claude in iOS Settings. Withdrawing the access that was granted to websites or to location is done by deleting the widget. Both steps concern custom widgets in Claude for iOS on iPhone and iPad, a beta feature for Pro, Max, and Ultra subscribers.